A warehouse app needs its agent to check stock levels through a function that exists only in the company's Rust service. In Claude Managed Agents this is a custom tool: the agent requests the call, and your code executes it. The request reaches the Rust SDK's beta event stream as `AgentCustomToolUse`.

When `evaluated_permission` is `Allow`, no confirmation step is needed. Run the tool right away with `call.name` and `call.input`, a `serde_json::Value` (`cargo add serde_json`), then return the output string under the call's ID:

```rust
// Inside: Event::AgentCustomToolUse(call) => match &call.evaluated_permission
// Permission = BetaManagedAgentsAgentEvaluatedPermission
Some(Permission::Allow) => {
    let output: String = run_custom_tool(&call.name, &call.input);
    send(BetaManagedAgentsEventParams::user_custom_tool_result(&call.id, output)).await?;
}
```

You write `run_custom_tool`, and `send` wraps `events.send` for the session. Before this arm, skip any call whose ID already has a result. A slow lookup belongs in `tokio::spawn` (`spawn_blocking` for blocking code) so that the loop keeps reading.